**Q: I've been writing my plugin's SKILL.md as friendly advice, like "You should parse the config file," and using the same voice in the description. That's the recommended style, isn't it?**

No. The component schemas of the create-cowork-plugin skill, in Anthropic's anthropics/knowledge-work-plugins repository, set a different voice for each part of a skill file. The `description` field in the YAML frontmatter is written in the third person, in the form "This skill should be used when...", and it names specific trigger phrases in quotes, such as "design an API" or "review API structure". The body of SKILL.md uses the imperative or infinitive form, so the instruction becomes "Parse the config file," not "You should parse the config file".